Support staff for a white-label quiz builder see the same banner, "Access denied," no matter what went wrong, and they cannot tell customers what to fix. The developer had merged several Claude API failures into one message, although the API keeps them apart.

- **401 `authentication_error`**: the API key is invalid or missing.
- **403 `permission_error`**: the operation is not allowed for this credential.
- **404 `not_found_error`**: the endpoint is unknown, or the model is not found or not available to the organization.

The last item tends to surprise people. A model that the organization cannot use normally produces a 404 rather than a 403. None of these three errors is retryable, so the quiz builder should stop and show a specific message: check the key for 401, check organization access and workspace settings in the Console for 403, and check the endpoint and model ID for 404.